**Q: What's the exit condition for a `while True` streaming tool loop against the Claude API?**

Break, and run nothing, in any of three situations: `stop_reason` is `end_turn`, `stop_reason` is `refusal`, or `response.content` holds no `tool_use` blocks (a text-only answer). Using the Anthropic Python SDK:

```python
tool_uses = [b for b in response.content if b.type == "tool_use"]
if response.stop_reason in ("end_turn", "refusal") or not tool_uses:
    break
```

The refusal case deserves attention, because the list can be non-empty there. A refusal may interrupt a `tool_use` block partway through its input, so the block exists but must never be executed. Testing only `not tool_uses` would miss it. Handle `pause_turn` and `schema_enforcement_failed` above this check, as each needs its own response.